Claude Cowork is Anthropic's product for handing tasks to Claude and steering them from anywhere. The user states a goal, and Cowork carries it out directly inside the folders and tools that the user has chosen. The result is delivered as finished work for the user to review. Because Claude operates in the files themselves, nobody has to copy text out of a chat or paste it into documents.